Searching a warehouse-inventory codebase after a Go SDK v2 upgrade, a developer finds helper calls that took nothing but a type value and can no longer be resolved. The service runs stock-count agents on Claude Managed Agents (beta) with Claude API version `2026-10-21`.

Go SDK v2 turned required one-value `Type` fields into constants, so constructors whose sole argument was that type had nothing left to accept. Four were removed:

* `BetaManagedAgentsEventParamsOfUserInterrupt`
* `BetaManagedAgentsMultiagentRosterEntryParamsOfBetaManagedAgentsMultiagentSelfs`
* `BetaManagedAgentsCredentialNetworkingParamsOfUnrestricted`
* `BetaOutputBehaviorParamOfCreateNew`

The replacement is to build the union (a struct with one field per variant) by hand and point the matching field at the variant's empty struct. The type marshals as its single value without being set. For the interrupt event, the replacement looks like this:

```go
BetaManagedAgentsEventParamsUnion{OfUserInterrupt: &anthropic.BetaManagedAgentsUserInterruptEventParams{}}
```